**`"streamable-http"` as an MCP server type**

`"streamable-http"` is an alias for the MCP (Model Context Protocol) server type `"http"`, which selects the streamable HTTP transport. The alias is accepted in `.mcp.json` and other JSON config files:

```json
{
  "mcpServers": {
    "secure-api": {
      "type": "streamable-http",
      "url": "https://api.example.com/mcp"
    }
  }
}
```

It is not meant for servers configured in code. The `McpHttpServerConfig` type in the Claude Agent SDKs declares `"http"` and nothing else, so write `"http"` for any server you pass programmatically.